A subtitle-translation service built on Claude has edited its system prompt and its glossary tool over several rounds. The lead developer wants the test report to show how far the current version has drifted from the original, and has been comparing old files by eye.

The claude-api skill's eval report can show a cumulative diff against the baseline, the unchanged version of the app. That view depends on snapshot pairs placed in the non-baseline variant directory: one `<name>.before.<ext>` and one `<name>.<ext>` for each edited file. For a variant that touched two files, the directory includes:

```
v3/
  system_prompt.before.txt
  system_prompt.txt
  glossary_tool.before.py
  glossary_tool.py
```

Without these pairs the cumulative vs-baseline diff is absent, and the builder gives no error. They sit alongside `change.md` and `change.patch`, the other files that non-baseline variants need.